You retried a Workload Identity Federation exchange on Claude Platform, opened the authentication history, and found nothing for the attempt. The HTTP status tells you where to look next. With a `400 invalid_request_error`, read the response message, which names the problem; such requests are turned away before the rule's organization is confirmed, so no history entry exists. With a `401`, the likeliest explanation is an unrecognized rule ID, so verify the value of `federation_rule_id`.